**Restraint in Root-Cause Investigation: The root-cause-capa Skill**

Claude for Manufacturing is a plugin in Anthropic's `anthropics/claude-plugins-official` repository. Its `root-cause-capa` skill investigates why a nonconformance happened and drafts the 8D, an eight-discipline corrective action report. The metrics named for the skill are CAPA (corrective and preventive action) closure time and first-pass yield. Several of its rules concern what Claude should decline to infer from weak evidence.

The failure mode that the skill ranks as highest-risk is timestamps that are misaligned across systems. Claude is told to detect the misalignment and refuse to correlate, on the reasoning that "a spurious correlation stated confidently is worse than no answer." Analysis that does not depend on time still runs, and the output says which analysis is which.

A related rule covers gaps in sensor data. If the sensor export does not cover the event window, Claude is to say so and must not reason from adjacent data as if it were the event.

Ties stay as ties. Where the evidence supports two candidate causes equally, both are presented and the tie is not broken artificially.

An empty history is also handled with care, because the skill holds that absence of recurrence is not evidence of a one-off. Claude is to state when no prior history exists. Without the quality document library, no recurrence check runs, and the result is reported as `no_searchable_history`, a value that is never read as a first occurrence.

Clustering carries two cautions. Three failures split two-to-one is not a pattern, and Claude is to say that plainly. When failures cluster by operator, the instruction is to name the pattern, not the person, because an investigation that terminates on an individual has usually stopped one question early.